A volunteer who maintains a community garden's plot-assignment agent wants the exact commands for staging a new server version next to the current one. The garden runs self-hosted Claude Managed Agents on Docker Compose.

She leaves the old stack running and changes into its Compose directory, the one containing its `docker-compose.yml`. From there she runs the following, replacing `<directory>` with the full path of the permanent directory that holds the new archive and `<archive>` with the archive's file name minus `.tar.gz`:

```bash
releases="<directory>"
tar -xzf "$releases/<archive>.tar.gz" -C "$releases" &&
sh "$releases/<archive>/compose/keep-names.sh" && cp .env compose.config.yaml "$releases/<archive>/compose/"
```

The chain extracts the archive, records the database and volume names in `.env`, and copies `.env` and `compose.config.yaml` into the new Compose directory. Should any command fail, she fixes the error before editing the new files.